**Strongest isolation for Claude Code?**

A dedicated virtual machine. Among the ways to isolate Claude Code, it gives the strongest separation because it has a kernel of its own. In cloud or microVM deployments it also has its own virtualized hardware.

Your options include:

- cloud instances
- local hypervisors
- microVMs such as Firecracker

A VM isolates the full operating system and does not require Docker, but its setup effort is high. It also leaves unchanged what goes to the model: your prompts and the files Claude reads are still sent to the Anthropic API or your configured provider.